**I added my bot to a group chat and it ignores everyone. How do groups work in the Telegram plugin for Claude Code?**

Groups are off by default, and each one must be opted in individually by its group ID:

```
/telegram:access group add -1001654782309
/telegram:access group rm -1001654782309
```

`group add` enables the group and `group rm` disables it. An enabled group starts with `requireMention: true`, so the bot responds only when it is @mentioned or replied to. Two flags change that. `--no-mention` makes the bot process every message, but it also requires disabling Telegram's privacy mode. `--allow id1,id2` restricts which members can trigger the bot:

```
/telegram:access group add -1001654782309 --no-mention
/telegram:access group add -1001654782309 --allow 412587349,628194073
```